**Trace walkthrough: one request, two advisor calls**

A research agent on the Claude Messages API uses the beta advisor tool (`advisor_20260301`), through which an executor model asks a stronger advisor model for guidance. The tool definition sets `max_tokens` to 2048, and in this trace the executor consulted twice.

*Usage data.* The response's `usage.iterations` holds an `advisor_message` entry for each consult, and `output_tokens` on that entry shows how near the call came to the cap. The first was well below it, and the second reached it.

*The second result block.*

```json
{
  "type": "advisor_tool_result",
  "tool_use_id": "srvtoolu_abc123",
  "content": {
    "type": "advisor_redacted_result",
    "encrypted_content": "...",
    "stop_reason": "max_tokens"
  }
}
```

The advice is encrypted, but `stop_reason` reveals the truncation. The plaintext `advisor_result` variant carries the same value, whichever advisor model is used.

*What the executor saw.* The API appended `[Advisor output truncated at max_tokens=2048.]` to the advice, naming the configured cap, so the executor had the notice in its own context. A client sees that marker too when the advisor returns plaintext `advisor_result` content. Neither the marker nor this `stop_reason` appears unless the tool definition sets `max_tokens`.

*Interpretation.* Difficult problems draw longer advice. Without a cap, advisor output averaged about 4,200 to 5,900 tokens on Anthropic's hard reasoning benchmark, against a typical 1,400 to 1,800 on lighter workloads. Those benchmark figures indicate a savings ratio and do not predict this agent's output.

*Decision.* The developer can raise the cap or let the executor continue with partial guidance. The `output_tokens` values from more traces show which choice suits the workload.